While building a recipe generator in Python, a developer loops over events from `client.messages.create(..., stream=True)`. The loop ends, and he finds that he has no complete recipe object to store in the user's cookbook.

That is how the low-level form of streaming in the Claude API Python SDK works. Passing `stream=True` to `messages.create()` hands over the raw events and performs no final-message accumulation. Anyone who wants the whole message from that form has to assemble it themselves.

Since the cookbook needs the finished message, the `messages.stream()` helper is the better match. It accumulates state while the response streams and provides `get_final_message()`:

```python
with client.messages.stream(
    model="claude-opus-5-6",
    max_tokens=64000,
    messages=[{"role": "user", "content": "Write a lentil soup recipe"}]
) as stream:
    for text in stream.text_stream:
        print(text, end="", flush=True)
    recipe = stream.get_final_message()
```

The `stream=True` form remains useful when only the events matter and lower memory use is the goal.